A newly written investment thesis needs both a case and an exit. The case consists of a core statement in 1-2 sentences, 3-5 key pillars (the supporting arguments), catalysts, and a target price or valuation for the scenario where the thesis plays out. The other side covers 3-5 key risks that would invalidate it and a stop-loss trigger defining what would cause an exit. Together with the company's name, ticker and Long or Short direction, these are the fields Claude captures under thesis-tracker, a skill in Anthropic's anthropics/financial-services repository.